**Q: What network setup do Claude Code self-hosted runners need for production? I was going to use host networking and leave outbound open.**

Change both. Outbound traffic from runner and session containers should be default-deny, meaning blocked unless you explicitly allow it, and you enforce that at your own network boundary on every environment. Each runner container also needs its own network namespace, so that it doesn't share the loopback address of the host or of other containers. A runner executes arbitrary, model-directed code for everyone who can dispatch a session to it, so put both controls in place before connecting production systems. Claude Code self-hosted environments are in public beta on Team and Enterprise plans.